`/claude-api cost-optimize`, Anthropic's Claude Code command for auditing the cost of Claude API applications, ranks the available savings once it has profiled spend. It starts with prompt caching, trimming what each request carries (which includes a prompt-audit for prompting anti-patterns), bounding output, and batching unattended work. If an evaluation is supplied, it goes further and computes cost and performance across effort levels and model choices.

```
/claude-api cost-optimize
```